**Where does skill-creator document the format of files like evals.json? I assumed it would be inside the grader instructions.**

The formats are documented in a separate place. Skill-creator, the skill in Anthropic's claude-plugins-official GitHub repository for creating, improving and measuring skills, has a `references/` directory for additional documentation. The file it lists there is `references/schemas.md`, which gives the JSON structures for evals.json, grading.json and other such files.

The grader instructions, `agents/grader.md`, are in the `agents/` directory and are described as covering how to evaluate assertions against outputs. For the JSON shape of evals.json or grading.json, the file that skill-creator's SKILL.md points to is `references/schemas.md`.